Most requests for quote arrive with at least one gap, so a recommendation that waited for the customer's answers would stall nearly every inquiry. For that reason the Claude for Manufacturing quoting chain gives a provisional bid/no-bid straight away, listing its reasoning and the open questions that could alter it. Each line gets a call alongside the overall one, and `partial` marks an inquiry whose lines deserve different answers. The estimator then confirms or declines at the approval point called Gate 2. All of this is step 5 of `rfq-to-quote`.